**Q: If I tell the email-agent demo something like "notify me when boss sends urgent emails", what is Claude supposed to do with that?**

The listener-creator skill in the email-agent demo of Anthropic's claude-agent-sdk-demos repository gives Claude a procedure for building a listener, a TypeScript file that monitors email events. Claude is told to:

1. Ask clarifying questions if the intent is unclear, covering the sender, keywords, desired action and urgency.
2. Choose the event type, which is usually `email_received`.
3. Create the TypeScript file in `agent/custom_scripts/listeners/` with the Write tool, including proper imports, a descriptive config, a handler with early filtering and appropriate context method calls.
4. Return a listener reference such as `[listener:boss-urgent-watcher.ts]`.
5. Confirm with you that the listener matches your intent.